Under the `aia-generation` skill in Anthropic's claude-for-legal repository, the deployment stage of an AI system changes what its impact assessment contains. A proposed system gets a design review, which asks whether it can be built safely. A pilot gets the design review plus a "before you scale" gate. A live system gets a retrospective check on whether it has caused harm, together with a go-forward review. A live-and-scaled system gets all of these, plus a remediation plan if issues are found, because it cannot just be turned off.